**Q: How can I tell whether my scVI run trained properly?**

Plot the training and validation curves together. The scRNA-seq integration reference in the scvi-tools skill of Anthropic's bio-research plugin monitors scVI training through the ELBO values that the model records in its `history`. It draws `model.history["elbo_train"]` and `model.history["elbo_validation"]` on one set of axes, with epoch on the x-axis and ELBO on the y-axis. The reference says the curves should show convergence without overfitting.

```python
import matplotlib.pyplot as plt

fig, ax = plt.subplots()
ax.plot(model.history["elbo_train"], label="Train")
ax.plot(model.history["elbo_validation"], label="Validation")
ax.set_xlabel("Epoch")
ax.set_ylabel("ELBO")
ax.legend()
```